A browser tool call in Claude's beta Messages API can come from the model itself or from a server tool acting on the model's behalf. Browser tool use blocks, including those for `hold_key`, `hover`, `javascript_exec` and `key`, have a field that tells these two cases apart, though the field is optional. It is named `caller`, and its type is `BetaToolUseCaller`.